A veterinary-clinic scheduling product assumes that its general-purpose route accepts anyone, so the team plans to flip a clinic network over during lunch and tell the network afterward. The network stores data in a bucket of its own.

Both assumptions conflict with how Claude Platform handles moving a customer off Enterprise Frontier Safeguards (EFS). Two checks come before any requests move:

1. **Check for refusals.** Review how customers without EFS are served. The workspace without EFS can also refuse a customer's requests once their approval ends, so it isn't a guaranteed fallback.
2. **Ask the customer.** When the customer holds their own bucket, as the clinic network does, the platform asks them first. The workspace without EFS won't use that bucket or its key.

After both checks, the team sends the network's requests through the workspace without EFS, still carrying the network's user profile ID.